At a large manufacturer on the Enterprise plan, Adaeze is piloting Claude in Slack and wants access to follow the roles she assigns instead of being open to the whole workspace. Her workaround so far has been asking other staff not to use it.

Claude Tag has a setting for this. On Enterprise, the access toggle is labeled **Restrict to roles with Claude Tag access**. As an Owner, Adaeze goes to **Claude's access > Channels > Slack**, opens the **Advanced** tab, and turns it on under **Access**.

From then on, each person needs two things to use Claude: a connected Claude account in the organization, and a role that grants the **Claude Tag in Slack** capability. Built-in roles such as User and Owner grant that capability automatically, so the restriction blocks members only when they are on a custom role that doesn't grant it.